Voice AI agents that place phone calls and answer them are the product that one Claude marketplace listing is organized around. The listing is for a connector called Vapi MCP, and it describes the underlying service as "a platform for building voice AI agents that make and answer phone calls." The platform described in those words is Vapi.